**Build command for the file-copying container?**

*Self-hosted Claude Managed Agents, Kubernetes sandboxes. How do I build the image that copies files in and out?*

Change to the top directory of the archive for the release you're currently running. Give `$REGISTRY`, `$TAG`, and `$PLATFORM` the values you used when building the other images, then run:

```bash
docker buildx build --platform "$PLATFORM" -f kubernetes/filesync/Dockerfile -t "$REGISTRY/cma-filesync:$TAG" --push .
```

This one command builds the `cma-filesync` image from `kubernetes/filesync/Dockerfile` and pushes it to your registry. The result is the extra container that each sandbox pod needs for copying, a capability of the Files API, which self-hosted servers offer in preview.